**Q: Do our human admins need API keys to change spend limits on the Claude apps gateway? I'd like the audit trail to show which person did it.**

They don't need keys. Besides `x-api-key` keys, the gateway's admin API accepts a gateway bearer token whose `groups` claim includes one of the groups listed in `admin.admin_groups`.

This method is the preferred one for human admins because of how it's audited. Actions are logged as `oidc:<sub>`, where `sub` is the stable OpenID Connect user ID that your identity provider assigns, whereas a key is logged as `admin-key:<id>`. Keep in mind that such a token grants full access. If someone should be limited to `GET` requests, that comes from a key in `admin.read_keys`.